The team behind a recipe-site cleanup agent wants it to edit files freely, never search the internet, and stop for a person before running shell commands. Each wish concerns a single ability, so one blanket setting cannot express them.

Claude Managed Agents handles this through the `configs` array of `agent_toolset_20260401`, the prebuilt toolset. Every entry overrides the defaults for one built-in tool and is shaped `{ "name": "...", "type": "...", "enabled": bool, "permission_policy": {...} }`. The `name` picks the tool: `bash`, `read`, `write`, `edit`, `glob`, `grep`, `web_fetch` or `web_search`. Entries for `web_search` and `web_fetch` also accept web settings.

```json
{
  "type": "agent_toolset_20260401",
  "configs": [
    { "name": "bash", "permission_policy": { "type": "always_ask" } },
    { "name": "web_search", "enabled": false }
  ]
}
```

Here `always_ask` pauses shell calls for approval, and `enabled: false` switches off web search.